**`thinking`: one configuration field, model-specific results**

`thinking` configures Claude's thinking, the feature that lets Claude reason through a problem before answering. The feature is stable on the Claude API. A value placed in this field has no universal meaning, because its effect depends on the model: code that targets both `claude-opus-5-5` and `claude-haiku-4-5-20251001` should check each value against each model. Using thinking also brings display defaults, and certain limits apply with it. Display choices leave the cost alone, since the bill is identical for every `display` value. Keeping the thinking settings unchanged across a conversation lets the prompt cache keep matching.